**After applying approved ZDR criteria: two groups of customers**

Applying criteria that Anthropic approved in writing splits your Claude Platform end customers into two groups. Those who fall short of the criteria aren't ruled out yet, because you also look them up on Anthropic's eligibility list for zero data retention (ZDR). Those who satisfy the criteria get marked as eligible, and the type value to use for that mark is `policy`.